**The Instagram plugin in the Claude marketplace**

Among the plugins listed in the Claude marketplace is one named Instagram, which brings an account's direct messages (DMs) and comments into Claude so that they can be answered there. Its listing describes two ways of working.

In the first, the user signs in with Instagram. Claude can then show the user their conversations and comments, and the user sends the replies they approve. Approval is part of the described flow, so what goes out is what the user has accepted.

The second way starts from pasted text. A user copies a conversation into Claude and, according to the listing, gets three things back: a reply drafted in the user's own voice, a quick read of the lead, and a suggested next step. A lead, in this sense, is the person on the other side of the conversation, considered as a possible customer.

The plugin is made up of three listed parts. One is a connector, the piece that links Claude to an outside service. It is also named Instagram, and it connects to mcp.lia.im. The other two parts are components named configure and inbox, which concern the account connection and the handling of messages respectively. The marketplace page offers the plugin through a button labelled "Add to Claude".